**The Credential kind field for the Vertex AI provider**

**Credential kind** is a field in the **Vertex AI credentials** card of Claude Desktop on 3P. It selects how the app authenticates to Google Cloud's Agent Platform (formerly Vertex AI), and each value stands for one approach:

| Credential kind | Authentication approach |
| - | - |
| **Cloud vendor profile** | Service-account key |
| **Interactive sign-in** | In-app Google sign-in |
| **Workforce Identity** | In-app Workforce Identity sign-in |
| **Helper script** | Credential helper |